**Q: I'm the Primary Owner. "Move everything" from standalone Claude Design left some projects stuck on bad files. Can I force them through? I assume the owners get a prompt.**

You can, but they get no prompt and no message. On Team and Enterprise plans, an Owner or the Primary Owner can move everyone's projects without the blocking files. That leaves those files out for good, including in private projects, so use it last. Tell people first so they can fix their files, then:

1. Click "Move what's left" in the banner or in the Claude Design menu on the Artifacts page in Claude, and let that move finish.
2. In the results, open "Can't move in full yet."
3. Click "Move without those files."